**I'm new to this and just want a terminal command. Can someone show me a full curl call that adds a person to an RBAC group in our Claude Enterprise organization?**

This command calls the Claude API's Add RBAC Group Member endpoint:

```bash
curl https://api.anthropic.com/v1/organizations/rbac_groups/$RBAC_GROUP_ID/members \
    -H 'Content-Type: application/json' \
    -H 'anthropic-version: 2026-10-21' \
    -H "Authorization: Bearer $ANTHROPIC_API_KEY" \
    -d '{
          "user_id": "user_01WxYzAbCdEfGhJkMnPqRsTu"
        }'
```

Set the shell variable `RBAC_GROUP_ID` to the group's ID and `ANTHROPIC_API_KEY` to your API key, then swap the sample `user_id` for the ID of the User you're adding. The endpoint works for Claude Enterprise organizations only. It can't add anyone to a group provisioned by an identity provider (source type `"scim"`), since the API cannot modify those memberships.